**There's a workspace called "Claude Code" in our Claude Console that nobody remembers creating. OK to archive it during cleanup?**

Leave it alone if anyone uses Claude Code through your organization's Console billing. Once the Claude Code workspace is archived, members of your organization can no longer sign in to Claude Code through Console billing. That affects the whole organization, and archiving a workspace can't be undone.

Nobody remembers creating it because Anthropic did so automatically, when a member first signed in to Claude Code with their Claude Console account. Each member who signs in later is added the same way, and Claude Code mints their per-user API key in that workspace.